**We wired `replace_triggered_by` onto an `anthropic_federation_rule`. The provider's deletion protection will flag it at plan time if that's a problem, won't it?**

Don't count on that. When Terraform forces a replacement through `replace_triggered_by`, `-replace` or a tainted resource, it doesn't tell the Anthropic Terraform provider. The plan can therefore finish without errors, and the apply still fails while the rule's `deletion_protection` argument is on, which is its default.

The failure isn't always harmless, either. Before the apply stops, it can destroy resources that depend on the protected one. If you intend the replacement, turn protection off first in an apply of its own, since the provider reads the setting from state, and force the replacement afterward.